**Q: I'm new to QuickDesign's command-line tool and keep seeing `QUICKDESIGN_SUPABASE_ANON_KEY`. What is it for, and which kind of key goes in it?**

That variable holds the Supabase API key for `@quickdesign/cli`. It accepts either format: the legacy anon JWT or the new `sb_publishable_...` key.

The CLI uses the key for token refresh and for the `design` subcommands. Those subcommands call PostgREST directly, with row-level security (RLS) scoping the data to the user.

A production default ships in the binary. When you need a different key, for example after a key rotation, override it through the variable or through the config command:

```bash
export QUICKDESIGN_SUPABASE_ANON_KEY="<your supabase anon key>"
# or
quickdesign auth config set supabase_anon_key <key>
```